Without the admin role, neither a user nor a service account can get a token for the Claude Admin API's Workload Identity Federation (WIF) endpoints. Admins have two routes: signing in personally produces a token that acts as that user, while federation produces a token that acts as a service account and is barred from some WIF management operations. Either way, access spans the entire organization and a workspace binding has no effect on these endpoints. The scope that the OAuth bearer token must carry is `org:admin`.